Three Vertex regions, named global, us and eu, gained a quicker option in Claude Code with version 2.1.322. The option comes with a fallback: should Vertex turn it down, Claude Code carries on at standard speed. Users of Anthropic's coding tool on Vertex in those regions know this option as fast mode, which was the addition that 2.1.322 delivered.